**Reading a Plugin object from List Plugins**

`GET /v1/organizations/plugins` in the Claude API lists Plugins for Claude Enterprise organizations; Claude Platform (Claude Console) organizations and organizations with HIPAA readiness enabled are excluded. Each entry of the response's `data` array is a Plugin object. This is an example entry:

```json
{
  "id": "plugin_01JyHfbRkZvD1gW7oTqXc3Ne",
  "components": [
    {
      "description": "description",
      "name": "review-pr",
      "type": "skill"
    }
  ],
  "content_scan": {
    "assessment": "warn",
    "reason": "credential_exposure",
    "status": "completed"
  },
  "created_at": "2026-03-14T09:26:53.589793Z",
  "created_by": {
    "email_address": "user@example.com",
    "type": "user_actor",
    "user_id": "user_01WxYzAbCdEfGhJkMnPqRsTu"
  },
  "description": "Reviews pull requests against your team's conventions.",
  "display_name": "Code Review Helper",
  "latest_version_id": "pluginver_01KaZmQpRsTuVwXyZ2b4c6d8",
  "manifest_version": "1.2.0",
  "marketplace_id": "marketplace_01HxQ3v9KpZ2mTn8RwLc4Ys7",
  "name": "code-review-helper",
  "organization_installation_preference": "auto_install",
  "organization_installation_preference_inherited": true,
  "owner": {
    "type": "organization"
  },
  "reach": "contained",
  "served_version_id": "pluginver_01K9wPcHd4Rm2Tx8Vq6Ln3Sb",
  "served_version_pinned": true,
  "type": "plugin",
  "updated_at": "2026-03-14T09:26:53.589793Z"
}
```

The object identifies itself with `type: "plugin"` and an `id` that begins with `plugin_`. Its descriptive fields are `name`, `display_name` and `description`, and `components` here holds one component of type `skill`. The `content_scan` object has three fields: `assessment`, `reason` and `status`. Version information appears in `manifest_version`, `latest_version_id`, `served_version_id` and `served_version_pinned`; in this example the latest and served version IDs differ. History and ownership show in `created_at`, `created_by`, `updated_at` and `owner`. The entry also carries `reach`, `organization_installation_preference` and `organization_installation_preference_inherited`.

One field leads directly to a follow-up query. The `marketplace_id` value has the `marketplace_` prefix that the query parameter of the same name expects, so a request with `marketplace_id=marketplace_01HxQ3v9KpZ2mTn8RwLc4Ys7` returns only the Plugins in that plugin marketplace.